The outreach counter on a sales rep's iPhone Home Screen, made by Claude, still has last quarter's target. He is about to delete it and ask for a new one from scratch.

There's no need, because a custom widget in Claude for iOS (in beta on the Pro, Max, and Ultra plans) can be changed by asking. He can go back to the chat where he made the widget and say, for example, "Set the goal to 10." He can also open the widget in Artifacts in the Claude app and type the change in the box at the bottom. That second route starts a new chat.

Both routes also work for fixing a broken widget. If the widget fails to load, he may see "Fix with Claude." Changing a widget counts toward his plan's usage limits.